In a stock-photo captioning tool, a stream from `claude-sonnet-5` fails while picking up an unfinished batch of captions. The tool sends the request again and appends the result, leaving the failed attempt's sentences on screen. The developer expected the second try to be a free copy of the first.

Under Resumable Messages, a Claude API beta enabled with the header `resumption-2026-10-08`, a resuming request continues a turn by sending its token, and a retry of it is real work. Each retry that the API serves is billed and generates new output. Server tools can also run a second time.

On the display side, delete the new output that the failed stream produced, because the retry writes its own. Resending with the same token remains the correct response to a 429, a 5xx, a stream `error` event or a missing response.